# Conversation state in the Claude API

People who chat with Claude inside an app expect it to remember what they have already said. The Claude API, part of Claude Platform, does not remember earlier messages. The work of remembering therefore falls to the app, which must send Claude the whole conversation each time a new message arrives.

Consider an online clothing shop whose app lets customers ask Claude about returns. A customer named Leo first writes that his rain jacket from order 4821 was delivered on November 2, is unworn, and is a size too small. He then asks, "Can I still return it?" An app that passed along only this second message would leave Claude with no way to know what "it" means, since the jacket was described in a message the API did not retain.

The standard solution is a list. An app built on the Claude API follows four rules:

1. It keeps one list of messages for each conversation.
2. It saves every message in that list.
3. It sends Claude the whole list with each new message.
4. It leaves what is already in the list unchanged.

Under these rules, Leo's question reaches Claude together with his description of the jacket, and the pronoun has something to point to.

Developers who would rather not send the whole conversation every time have an alternative to try: message threads, a feature that is in beta.